**Do I need my own paging loop to dump a plugin's access rules?**

*Python SDK, plugin with many group settings. Also, what order do they come in?*

No loop of your own is needed, because iterating the result fetches further pages automatically:

```python
client = anthropic.Anthropic()

for setting in client.organization.plugins.installation_settings.list(
    "plugin_01Hq3vX8kZcN2mB7pR4tY9wL"
):
    print(setting.plugin_id, setting.installation_preference)
```

This calls `GET /v1/organizations/plugins/{plugin_id}/installation_settings` in the Claude Enterprise Plugins API, with the `read:plugins` scope. Results are ordered by `created_at` descending and cover an organization-owned plugin's group settings plus its own organization-wide setting. The latter is missing while the plugin inherits its marketplace's default. The endpoint's `target_type` filter narrows the list to `organization` or `rbac_group`.